**A Java server that one client can reach and another cannot**

Priyanka, an integration engineer, finished the Java weather server from the Model Context Protocol (MCP) "Build an MCP server" tutorial. One client on her team connects to it, while a newly written client fails every time, and she suspects her code.

The protocol version is the first thing to check. MCP is versioned by date, and this Java server, built on Spring AI, uses protocol version 2025-11-25, which is what the latest stable release of the MCP Java SDK supports. A client that also supports 2025-11-25 can connect. A client that supports only 2026-07-28 cannot.

Priyanka should find out which protocol versions the failing client supports. If 2026-07-28 is its only version, the failure is expected, and she needs a client that supports 2025-11-25 to reach the Java server.